**Q: Two Anthropic organizations, one Terraform config. Possible? One of them is handled by a module.**

Yes. With the Anthropic Terraform provider on the Claude API, each extra identity gets its own provider block with an alias. Resources choose a block through `provider`, while modules use the plural `providers`:

```hcl
provider "anthropic" {
  organization_id = var.organization_id
}

provider "anthropic" {
  alias           = "research"
  organization_id = var.research_organization_id
  profile         = "research"
}

module "research" {
  source    = "./modules/research"
  providers = { anthropic = anthropic.research }
}
```

The unaliased block takes whatever the environment provides, such as a federation profile in `ANTHROPIC_PROFILE` or the active login. The aliased one uses only the profile created by `ant auth login --profile research`, since a block that sets `profile` ignores all other credentials in the environment.